**Guardrails in two SDKs**

A guardrail is a check that can stop a bad request from being processed or a bad answer from being returned. The OpenAI Agents SDK and the Claude Agent SDK (Python) place such checks in different parts of a program.

The OpenAI Agents SDK makes them framework objects. A function decorated with `@input_guardrail` validates the user's message and runs concurrently with the agent, while one decorated with `@output_guardrail` validates the final answer. Both are registered on the `Agent`. To block, either returns `GuardrailFunctionOutput(tripwire_triggered=True)`, which raises `InputGuardrailTripwireTriggered` or its output variant.

In a port to the Claude Agent SDK, the checks turn into ordinary functions that your own run function calls. The input check runs before the client starts. The output check runs once the loop has finished, on `ResultMessage.result`, the field that holds the agent's final text. No tripwire exception is raised: a failed input check leads to an early return, and a failed output check leads the code to override the result.

Hooks, which are callbacks that the SDK fires at set points in a run, cover only part of this ground. `UserPromptSubmit` fires before the prompt reaches Claude and can block it, so it is the nearest structural counterpart of `@input_guardrail`. As of March 9, 2026, a block from that hook left `ResultMessage.result` as an empty string, and the reason did not reach the caller. On the output side there is no clean equivalent, since the `Stop` hook fires after the response completes but does not rewrite it. An `@output_guardrail` therefore becomes a plain function applied to `ResultMessage.result`.